Santiago's Kubernetes cluster shows the workers for Claude Code tasks exiting and restarting all day. He suspects a crash loop, and he has also written a cleanup job to wipe one developer's cloned code before another's arrives.

The exits are intended. A runner in a Claude Code self-hosted environment (public beta on Team and Enterprise plans, off by default) locks to the owner of its first session. With `--drain-grace-sec` at its default of `0`, it exits as soon as its active sessions finish, so an orchestrator such as Kubernetes can restart it with a fresh disk, ready for any owner. This lifecycle isolates each owner's checked-out code without the runner deleting disk state between owners.

To let a runner wait for more of the same owner's work, set a positive value:

```
--drain-grace-sec 120
```

The runner then polls that owner's queue for 120 seconds before exiting.